**Can my MCP server trim skill entries down to just name and description, and list only the main files?**

No on both counts. Servers implementing the MCP Skills extension (`io.modelcontextprotocol/skills`) MUST preserve all frontmatter fields and publish complete manifests computed from the bytes they serve. The manifest is the list of the skill's files with their sizes and digests. The exception is a skill whose resources are declared `"dynamic"`, the setting for generated content without stable digests.

Host behavior shows why trimming breaks things. For skills with a manifest, hosts compare the `SKILL.md` frontmatter field-by-field with the entry's `frontmatter`, restrict reads to URIs in the manifest, and verify each file's raw byte size and SHA-256 digest. A file left out of the manifest can't be read, and a digest computed from different bytes fails verification.